Every morning a freelance translator pastes the same note into Claude: her language pairs, her regular clients, her preference for formal register. Claude's memory makes that note unnecessary. With memory, Claude remembers context from her chats and carries it into new conversations and into tasks that she hands to Claude Cowork, building understanding over time rather than starting blank.

She probably has nothing to enable. Memory is on by default for Free, Pro, Max, and Ultra plans on the web, Claude Desktop, and Claude Mobile; on her phone she should update to the latest version of the app. Team and Enterprise plans differ, since owners there control whether memory is available. For Cowork, memory works only when Cowork runs in the cloud, not in sessions running locally on her computer.